**Q: TypeScript has `@anthropic-ai/bedrock-sdk`, so I went hunting for a matching Bedrock gem and Composer package. Do Ruby and PHP work that way? What about Rust?**

They're set up differently. For Claude in Amazon Bedrock, PHP and Ruby install the Anthropic SDK and put an AWS library beside it.

PHP does it in a single Composer command:

```bash
composer require anthropic-ai/sdk aws/aws-sdk-php
```

Ruby takes two Bundler commands:

```bash
bundle add anthropic
bundle add aws-sdk-core
```

Rust switches on the `bedrock` feature flag of the `anthropic` crate, then adds `tokio` with the `macros` and `rt-multi-thread` features:

```bash
cargo add anthropic --features bedrock
cargo add tokio --features macros,rt-multi-thread
```